**Reviewing a teammate's Python script for customer-managed keys on Claude Platform. It ends with `workspaces.update`, which looks out of place next to the `external_keys` calls. Bug?**

That is correct code. In the Admin API, a customer-managed encryption key (CMEK) gets attached by updating the workspace and setting its `external_key_id`. The create and validate steps use `external_keys` methods, but this step doesn't:

```python
import anthropic

client = anthropic.Anthropic()

workspace = client.organization.workspaces.update(
    "<workspace-id>", external_key_id="ekey_<id>"
)

print(f"external_key_id: {workspace.external_key_id}")
```

What comes back is the workspace object, and its `external_key_id` field carries the ID of the key now attached. Give this line the closest review in the script: the attachment can't be undone, and if the key is deleted later, Anthropic can't recover the data it protects.